**Can I call my Agent Skill `Claude_PDF_Helper`?**

No, that value breaks three rules for the `name` field in the YAML frontmatter of `SKILL.md`, the file every Agent Skill requires. A name may use only lowercase letters, numbers, and hyphens, which rules out both the capitals and the underscores. It also can't contain either reserved word, `anthropic` or `claude`. Two further limits apply: the name can be no longer than 64 characters, and XML tags aren't allowed in it. Dropping the reserved word and switching to lowercase with a hyphen gives a valid name:

```markdown
---
name: pdf-helper
description: Extract text and tables from PDF files. Use when working with PDF files.
---
```